For two hours, a developer at a bike-share operator has been editing network middleware settings. Claude's calls to the dock status tool arrive, but they come back with a redirect code, and nothing he changes has any effect.

He is editing the wrong component. In an MCP tunnel in Claude Enterprise, the proxy sits in front of the Model Context Protocol (MCP) server and returns that server's response unchanged. A `request completed` log line with status 421 or a redirect therefore reports the server's own answer. The correction belongs in one of two places:

- **Server settings**, for 421: add the host and port of the route's internal URL to the server's allowed hosts.
- **The connector URL**, for 301, 302, 307, or 308: use the final path, with any trailing slash.

Research preview tunnels follow this only from release 3.0.0.